**Securities and Antitrust Elements in the Claim-Chart Skill**

Anthropic's claude-for-legal repository on GitHub includes the litigation-legal plugin, whose claim-chart skill carries a reference file called `element-templates.md`. An element is one component of a cause of action, and the file lists baseline elements for common civil claims, among them securities, antitrust, employment and trade secret/IP claims. In the file's own words, "These are a baseline, not the controlling law." The jurisdiction's pattern jury instruction or governing statute controls and must be confirmed before any mapping begins.

For §11 of the Securities Act, the template has three elements. The plaintiff acquired a security issued pursuant to a registration statement, that registration statement contained a material misrepresentation or omission, and the plaintiff's shares are traceable to the allegedly defective statement, a requirement called tracing. A caveat adds that liability on the issuer is strict, that underwriters and directors have due diligence defenses, and that damages are statutorily defined.

Two antitrust templates come from the Sherman Act. Section 1 concerns an agreement in restraint of trade and has five elements: a contract, combination or conspiracy, meaning concerted action between two or more independent economic actors; an unreasonable restraint of trade, shown through per se illegal categories or rule-of-reason analysis; an effect on interstate commerce; antitrust injury; and damages.

Section 2 concerns monopolization and has four elements. The first is possession of monopoly power in the relevant market. The second is willful acquisition or maintenance of that power, which the template distinguishes from growth or development that results from a superior product, business acumen or historic accident. Antitrust injury and damages complete the list, as they do under § 1.